A project ported to Claude may still contain a helper that estimates tokens with `tiktoken`, `gpt-tokenizer` or a similar library. Every figure such a helper returns is wrong for Claude models, whichever of those tokenizers it relies on. The fix is to have the helper ask the Claude API, passing the text as a message along with the model ID planned for inference. The endpoint to call is `count_tokens` (`POST /v1/messages/count_tokens`), which gives accurate counts against Claude models.